**I'm new to Managed Agents. Do links have to be written out in full, with `https://`, before the agent can fetch them? And what about clickable text on a page?**

The scheme is optional. Claude Managed Agents (beta) lets `web_fetch` open only URLs that already appeared in the session from an accepted source, such as a user message, and a bare form like `example.com/docs` can count under that rule.

Links that display words are less dependable. When a page shows "Contact support" in place of the address behind it, `web_fetch` cannot always open that link, since text from a previously fetched page counts where the full URL is shown. If the agent needs that destination, put its URL in a user message.